A Claude API request can succeed and still place data outside legacy zero data retention (Legacy ZDR). Unless the feature eligibility table notes a block, nothing stops an organization from submitting a batch job, uploading a file or running code in a persistent container, and each feature's documented policy then decides retention for that data. Deleting it is a matter to raise with the Anthropic account representative. These stateful features, the Batch API, Files API and code execution among them, are marked "No" for ZDR.